# Design note: shared user profiles in an EFS offering

**Context.** Our product runs on Claude Platform and offers Enterprise Frontier Safeguards (EFS) to our customers (end customers). Part of the product is classified as a non-promptable offering and part as a promptable one. Requests carry the ID of a user profile. A shared user profile is one that covers multiple end customers.

**Decision 1: one shared profile for the non-promptable offering.** Claude Platform lets a single profile, marked as non-promptable, cover every end customer of that offering apart from those who must be eligible. The exceptions are end customers who store their own safety data and review their own Safety Cases. We will create an individual profile for each of them.

**Accepted risk.** If the shared profile is restricted or banned, the effect reaches all end customers covered by it, and is not limited to one of them. Our incident plan treats such an event as affecting that whole group.

**Decision 2: promptable traffic stays off the shared profile.** Living in the same product gives the promptable offering no access to it. The request layer will therefore pick the profile by offering as well as by customer.

**Decision 3: stable assignments.** The user profile for an end customer is meant to stay the same. When a change can't be avoided, the limit is one change within any 30-day period. We will record the date of each reassignment in our own database, so that a customer moved to a different profile on one day is not moved again inside the following 30 days.